**How registry-browser matches a query**

`registry-browser`, the Legal Builder Hub skill for finding community legal skills (in Anthropic's anthropics/claude-for-legal repository), compares the user's query with skill names and descriptions. Its instructions say: "Simple keyword match is fine — these are small enough that fuzzy search is overkill." Besides keyword search, the skill allows browsing by category, provided the registry being browsed organizes its skills that way.